**Q: I've got the address of our package mirror. Where do I enter it so Claude Science installs from it on my computer?**

That depends on your plan.

**Pro, Max, and Ultra:** open the Claude desktop app, go to **Science** in the sidebar, and fill in **Package mirror** under **Your computer**. If **Science** isn't in your sidebar, look in **Settings > Capabilities**.

**Team and Enterprise:** an Owner saves the addresses. They go to **Organization settings > Capabilities** and, under **Code execution**, select **Add** next to **Organization package mirrors**.

Saving the addresses is the first of four steps. The others are turning on **Use the internet while making files** (**Allow network egress** in some accounts), adding a login if the mirror needs one, and restarting the Claude desktop app on each computer.